# Async tool calls that outlast a compaction

Threshold compaction, a beta feature of the Claude Messages API (header `compact-2026-01-12`, edit type `compact_20260112`), summarizes older context when input tokens reach a trigger and returns the result in a `compaction` block. Async tools complicate this, because one async call can produce several `tool_result` blocks over time, and compaction can land between them.

A call's state is read from its latest `tool_result` before the `compaction` block. If that result has `status: "running"`, the call was still running at the block.

For such a call, the history has to stay. Pass the block back as usual, and leave every original message in place ahead of it. The API uses those messages to pair later `tool_result` blocks with their call. When they are missing, the request fails with the `unexpected tool_use_id` error. The requirement doesn't lapse when the call finishes, so the messages remain after its last result arrives.

With the originals present, the call accepts later results whether or not the block holds a summary, and Claude still receives the call along with its latest result. Retaining the history also costs few input tokens when the block has a summary: among the retained messages, only that call and that result are counted.

The messages can be released at a later `compaction` block that meets two conditions. It must have a summary, and no call may have been running at it. Everything before that later block can then be dropped. Dropping has one side effect to plan for: any `tool_addition` or `tool_removal` block among the discarded messages is undone.